**Fetching only a few results, and adding a beta header**

A consultant named Adaeze is demonstrating Terraform to a client and wants a short list on screen instead of every plugin marketplace the organization has. She also wants one lookup to send an extra beta value without changing the provider-wide settings.

Two optional arguments of `anthropic_beta_plugin_marketplaces`, a data source in the public-beta Anthropic Terraform provider, cover both wishes. `max_items` is a number giving the maximum count of items to fetch; left unset, or set to 0, it fetches all items. `betas` is a list of strings sent in the `anthropic-beta` header in addition to the provider's own `betas`, so the provider's values still go out.

```hcl
variable "extra_betas" {
  type = list(string)
}

data "anthropic_beta_plugin_marketplaces" "demo" {
  max_items = 5
  betas     = var.extra_betas
}
```

To get the full list later, she removes `max_items` or sets it to 0.